**Q: I'm browsing Anthropic's oncall-kit repo and found `test-fixtures/corpus/threads/INC-2010.md`. That's an invented incident, right?**

Yes. The On-Call Kit (anthropics/oncall-kit) labels INC-2010, dated 2026-06-22, "FICTIONAL — test fixture." It is written as a short incident-channel thread in which a made-up responder, Priya Shah, handles a `ci-flaky-test` alert in order. She first scopes the failure rate by pipeline for 6 hours against the previous day, using `sum(ci.test.failures) by (pipeline)`. Next she checks the timeline of releases and merges to ci/ paths, then reads one full failure log instead of just the summary. She names a root cause (a flaky auth test, with a slow issuer sandbox) and a fix (skip with expiry), and resolves once metrics return to baseline.